A general counsel at an engineering firm faces a busy quarter: managers in several states keep asking about pay and hours, the business plans to start hiring in a new country, and an internal investigation has to begin. Anthropic's employment-legal plugin, in the claude-for-legal repository, offers a command for each of these.

`/employment-legal:wage-hour-qa` answers jurisdiction-aware wage/hour questions, routing them against the jurisdictions in the company's footprint, meaning the states and countries where it has employees. `/employment-legal:expansion-kickoff` plans the employment-law workstream when a new country is on the roadmap. `/employment-legal:investigation-open` opens an internal investigation by creating the privileged workspace, starting the log and routing interviews.

All three appear in the tailored list of capabilities that the cold-start-interview skill offers once setup is finished, and the plugin's output is always a draft for attorney review.